# Sales call guide: four questions before you mention customer-paid usage

Account executives can rule Linked billing in or out in a few minutes. It is a beta feature of Claude Platform OAuth that lets a customer pay for the Claude usage in your product from their own Claude organization.

**"How do you pay for Claude API usage today?"**
The qualifying answer is directly to Anthropic, through prepaid credits or invoiced billing. A prospect with only a Claude subscription and no Claude API access of its own is ineligible and can't link your app.

**"Does the bill come through a cloud marketplace?"**
Organizations billed through the AWS, Google Cloud, or Azure marketplace can't be charged this way. Ask outright, because the refusal comes either when they try to link or on every request billed to them afterward. A link that completes doesn't prove that such an organization is billable.

**"Does this usage need HIPAA, FERPA, or customer-managed encryption key coverage?"**
If the answer is yes, don't offer Linked billing. Make clear to every prospect that their own zero data retention (ZDR), business associate agreement (BAA), customer-managed encryption keys (CMEK), and IP allowlist don't extend to requests that your app bills to them.

**"Which parts of our product will you use?"**
Check with engineering which endpoint each feature calls. Two can bill a customer: the Messages API (`/v1/messages`), except when a request uses billable code execution, and OpenAI SDK compatibility (`/v1/chat/completions`).

For a customer whose organization can't be billed, or a feature on an endpoint that can't bill, your company can serve the usage by sending requests that it pays for, unless Anthropic has limited your organization to billing customers.